**The script behind my Claude Code plugin command sometimes fails. How do I give users something more useful than a dead end?**

The plugin-dev plugin's command-development reference calls this graceful error handling. Its example runs a script from `${CLAUDE_PLUGIN_ROOT}`, the plugin directory, on the first argument `$1`, adds `2>&1`, and echoes `ERROR: $?` if the script fails. The prompt then covers both outcomes. After a success, the command reports results and suggests next steps. After a failure, it explains likely causes, provides troubleshooting steps and suggests alternative approaches.

```markdown
---
description: Process file with error handling
argument-hint: [file-path]
---

Try processing: !`node ${CLAUDE_PLUGIN_ROOT}/scripts/process.js $1 2>&1 || echo "ERROR: $?"`

If processing succeeded:
- Report results
- Suggest next steps

If processing failed:
- Explain likely causes
- Provide troubleshooting steps
- Suggest alternative approaches
```